An engineer at a farm equipment dealer is building a repair helper on Claude. She has service manuals, parts lists and results from an internal search, and so far her method is to send everything that might matter and hope it fits. She cannot say how much room any one manual takes.

The Claude Academy course on giving Claude the right context addresses this. It teaches three connected skills: giving Claude the right files and search results, knowing what they cost in tokens, and fitting them inside the context window, the limited space that everything sent to Claude goes into.

She needs to have made a first request already. The lessons use the Messages API, where the developer writes each request, and the code is Python, which she only needs to be able to read.